**Why do my Seedance UGC clips come back with background music and captions I never asked for?**

The QuickDesign skill, published in the anthropics/claude-plugins-community repository, treats both as known defaults of Seedance reference-to-video (R2V). Its reference file `no-music-no-subtitles.md` says that for UGC (user-generated-content style) videos, Seedance layers a music track under the voiceover. It also burns hallucinated subtitles into the pixels when the prompt contains quoted speech. The skill's authors call these two behaviors off-target and say that both kill the authentic creator vibe. By their account, both go away once two short lines are added to the prompt:

```
No music score. No subtitles or on-screen text.
```